**String amounts in a listed spend limit increase request**

Quoted figures such as `"50000"` and `"12050.5"` turn up in the example output of the Claude API's List Spend Limit Increase Requests endpoint (`GET /v1/organizations/spend_limit_increase_requests`). The first is the value of `amount` and the second is the value of `period_to_date_spend`, both written as strings. Beside them are `currency` (shown as `"USD"`), `period`, `actor`, `auto_raise`, `scope`, `source` and `spend_limit_id`. The object that groups these fields is `spend_summary`.